Custom-tool agents on Claude Managed Agents have to handle `requires_action` idle bounces as well as `end_turn`. That need explains why two notebooks in anthropics/claude-cookbooks, the gate tutorial `CMA_gate_human_in_the_loop.ipynb` and the MongoDB cookbook `CMA_with_mongodb_atlas.ipynb`, write their streaming event loop inline. The remaining notebooks can skip repeating the `match ev.type:` block by importing a shared helper, extracted from the line-by-line walkthrough in `CMA_iterate_fix_failing_tests.ipynb`. That helper, which leaves the `requires_action` case uncovered, is `utilities.stream_until_end_turn`.